Turning figures from a Confidential Information Memorandum (CIM), an offering memorandum, SEC filings, a web search or an MCP server into an Excel workbook that an investment committee can review takes three kinds of work: extraction, normalization and standardization. Private equity, investment banking and asset management teams are the intended users of such a workbook, called a data pack. Anthropic packages this job as a skill named datapack-builder, which ships in the Investment Banking plugin inside the anthropics/financial-services repository on GitHub.